An agent that needs streamed responses or a compacted context can stay on the beta tool runner in the Claude SDKs, since the automatic tool-calling loop works with both. To have the compacting happen on the server, enable the beta `compact-2026-01-12` and add a `compact_20260112` edit in `context_management`. That option is called server-side compaction.